# Pull request: add Cowork session listing to the Compliance API exporter

**What changes.** Our Python exporter already reads chats, files, and projects from the Compliance API for a Claude Enterprise organization. This change adds Cowork sessions, meaning individual Cowork conversations with Claude.

**Credentials.** Nothing is provisioned. The session endpoints accept the Compliance Access Key and `read:compliance_user_data` scope that the exporter uses today, so no key, scope, setting, or client update is required. I added a startup guard, because an Admin API key draws 403 Forbidden from the local and remote session endpoints alike:

```python
def check_key(key: str) -> None:
    if key.startswith("sk-ant-admin01-"):
        raise ValueError(
            "Admin API keys get 403 on session endpoints; "
            "use a Compliance Access Key with read:compliance_user_data"
        )
```

**Why both families are queried.** Cowork appears under two `product_surface` values. Sessions in Claude Desktop on the user's machine are local and carry `cowork`. Sessions in Anthropic-managed cloud environments are remote and carry `cowork_remote`; that group takes in sessions started on claude.ai web or mobile as well as cloud runs of Cowork scheduled tasks. Reading one family alone would miss the other group.

**The exporter's per-user option.** It narrows the remote list only. That filter takes user IDs, which the exporter fetches beforehand from the List organization users endpoint. The local session list has no user filter, so the option has no effect on the local request, and the help text says so. When the option is omitted, the exporter skips the user lookup, since listing sessions organization-wide has no prerequisite.